Thirty seconds seemed a generous timeout to the developer of an aquarium-maintenance app, whose background calls hold a long tank history ready while owners do 45-minute water changes. He skipped retry logic and now wonders what that shortcut costs.

Those calls are prompt cache keep-alive requests: `max_tokens: 0` resends of an unchanged prefix that stop the Claude API's 5-minute cache from expiring. Anthropic's test client for Claude Fable 5.2 made the same choices, waiting 30 seconds and never retrying. It gave up on 3 of 886 keep-alive requests, all in the schedule with 45-minute pauses, and the cache expired each time.

Without the two affected sessions, keep-alive averaged $0.65 USD per 5-issue session. Including them raised the mean to $0.73 USD, $0.20 USD above the 1-hour cache. For gaps that long on Claude Fable 5.2, the 1-hour cache was cheaper either way.